Before pointing a nightly reporting job at an agent, a data analyst named Hye-jin wants to know when it was last changed and whether it has been retired. The `anthropic_beta_agent` data source in the Anthropic Terraform provider (public beta) reads a Claude Managed Agents agent and exposes three time-related attributes. Both `created_at` and `updated_at` are timestamps in RFC 3339 format. The third, `archived_at`, gives when the agent was archived and is null if it is not archived.

```hcl
data "anthropic_beta_agent" "reports" {
  agent_id = var.agent_id
}

output "is_archived" {
  value = data.anthropic_beta_agent.reports.archived_at != null
}
```

A result of `false` tells Hye-jin that the agent has not been archived.